Before a Monday meeting, a marketing manager named Luis wants one graph from an automatically generated report as a standalone image for his slides. His workaround so far has been taking screenshots of the PDF.

Luis made the report with the Multi-Agent Research System, the Python `research-agent` demo in the `anthropics/claude-agent-sdk-demos` repository, so the images already exist as separate files. The demo's Data Analyst subagent, a helper agent spawned by the Lead Agent after the web research step, extracts metrics and generates charts. It works with four tools: `Glob`, `Read`, `Bash` and `Write`.

Its output lands in two folders. PNG visualizations go to `files/charts/`, and data summaries go to `files/data/`. Luis copies the PNG he needs from `files/charts/` and checks `files/data/` for the analyst's data summaries.